**We're moving a backend from a workspace key to a service account. Does the sender on flagged messages change shape?**

Yes, both the type and the ID field differ. On Claude Platform, a message read from the Safety Cases API (beta) reports the recorded sender in `actor`, and its type follows the credential that sent the message:

| Sender | `actor` type | ID field |
| --- | --- | --- |
| Workspace key | `api_actor` | `api_key_id` |
| Service account | `service_account_actor` | `service_account_id` |

Flagged messages that your backend sent with the workspace key carry the key's `api_key_id`, and the ones sent by the service account carry its `service_account_id`. Branch on the actor's type so that your Safety Case tooling handles both, along with a `null` actor and types you don't recognize.